The catering orders in a restaurant group's booking system have many layers: an event holds menus, menus hold dishes, and several fields can be left out. The developer exposing this to Claude as a tool has started pasting sample payloads into the tool's description text to show what a proper order looks like.

The Claude API has a dedicated place for those samples. A tool definition accepts an optional `input_examples` field, an array of example input objects that show Claude how to use the tool more effectively. It is especially useful for complex tools with nested objects, optional parameters, or format-sensitive inputs, and the catering tool has the first two. The developer moves the sample orders into `input_examples`, making each one valid against the tool's `input_schema`, and keeps the description for a clear explanation of what the tool does and when to use it.